The serving path behind a first-party product surface differs from the one that API customers use. As a result, a report that such a product keeps its prompt cache through some change does not show that a Claude API app will keep its own. A developer who reads a claim of this kind should treat it as unverified for the API and test it there directly. That test is an API-side probe.